**Q: Claude Enterprise org. What key and scope do I need to read the IP allowlist over the API?**

Use an organization-level Admin API key. For `GET /v1/organizations/ip_allowlist`, the beta endpoint that returns the allowlist and its enforcement state, the key needs one of three scopes:

- `read:ip_allowlist`
- `write:ip_allowlist`
- `read:org_audit`

Any single one is enough. A key that already holds `write:ip_allowlist` or `read:org_audit` can make the call without also holding `read:ip_allowlist`. These scope rules apply to Claude Enterprise; Claude Console organizations accept a different set of credentials. Whichever key you use, include the header `anthropic-beta: admin-ip-allowlist-2026-10-22`, or the request comes back as `404`.